**Exiting with a migration running and a prompt unanswered**

Picture a Python program whose Claude Managed Agents turn has ended, in a session with async tools, while a custom tool is halfway through a database migration and an approval question is still on screen. The reference client lets the migration complete before the process exits, and it doesn't wait for the person to reply. The tool was launched with an ordinary `threading.Thread(target=run, args=(event,))`, which the program waits for. The approval was launched with `threading.Thread(target=confirm, args=(event,), daemon=True)`, and the `daemon=True` flag is what keeps it from blocking exit.